**Q: Besides using AI, any coding habits recommended for email-agent listeners?**

Four of the best practices in the listener-creator skill cover this. The skill belongs to the email-agent demo in Anthropic's claude-agent-sdk-demos repository, and listeners there are TypeScript files with a `config` object and a `handler` function that react to email events.

- **Filter early.** Return as soon as an email fails basic criteria such as the sender.
- **Use clear IDs.** Each listener ID should be descriptive and unique.
- **Handle errors.** Wrap calls to context methods, such as `context.notify()` or `context.archiveEmail()`, in try-catch when appropriate.
- **Notify wisely.** Send a notification only when something is truly important.

An early filter looks like this:

```typescript
if (!email.from.includes("example@email.com")) return;
```